**Decision guide: choosing a predefined IAM role for Claude Models on Google Cloud (Anthropic managed)**

Google Cloud IAM controls access to Claude Models on Google Cloud (Anthropic managed), and three predefined roles cover progressively more. Pick one by asking what the caller has to do, then grant it on the Google Cloud project. The permissions inside the role are checked on a workspace or on the Anthropic organization.

*Does the caller only read workspace resources?* Choose `roles/claude.viewer`. It carries every `get` and `list` permission on workspace resources. A dashboard that lists batches or looks up models fits here. Sending messages and counting tokens are both outside this role.

*Does the caller create, change or run things in a workspace?* Choose `roles/claude.user`. It starts from everything Viewer has and adds all remaining permissions on workspace resources, among them `messages.create`, `messages.countTokens` and `environments.processWork`. An application backend that sends prompts to Claude belongs in this role.

*Does the caller need permissions checked on the Anthropic organization?* Choose `roles/claude.admin`. On top of everything in User, it adds the organization-level permissions, with `externalKeys.*` and `usageAnalytics.list` as examples.

One case can mislead: `usageAnalytics.list` ends in `list`, which makes it read-only, yet Viewer does not hold it. Viewer's read permissions apply to workspace resources, and `usageAnalytics.list` is checked on the organization. Among the predefined roles, a reporting job that needs `usageAnalytics.list` therefore needs Claude Admin, while a job that only reads workspace resources can stay on Claude Viewer.